**Is Voyage AI Python-only? Our Claude app needs embeddings, and half our services are written in TypeScript.**

No. Voyage AI by MongoDB, an embeddings provider you can consider because Anthropic has no embedding model of its own, gives you three routes to embedding vectors:

- The official `voyageai` package for Python.
- The official TypeScript client. With a model API key created in MongoDB Atlas, set its `environment` option to `https://ai.mongodb.com/v1`.
- Direct HTTP requests to the Atlas Embedding and Reranking API, such as a `curl` call to `https://ai.mongodb.com/v1/embeddings`.

Your TypeScript services can use the TypeScript client, your Python services can use `voyageai`, and anything else can send HTTP requests. If you go with Python and an Atlas key, install version 0.3.7 or later of the package.